**Q: I'm new to Claude Academy and just read that some learners were interviewed for a study about double-checking AI. How did they get picked? Did they get paid, or was it part of a course?**

They volunteered in response to an email. For Anthropic's September 2026 report "How people check Claude's work", everyone who registered for an AI Fluency course in Claude Academy during the fielding window (the period when the study was collecting interviews) found a note in their registration email. That note offered an optional research conversation. Nobody was compensated for taking part, and participation was separate from course enrollment. Because of this recruitment route, the participants were self-selected and motivated, and the report cautioned that their practices likely sat above a general-population baseline.